**Users connect integrations whenever they like, say a calendar at message twenty. Which beta lets Claude pick up that new MCP server?**

You want `inline-tools-2026-09-15`. In the Claude Messages API, that beta header lets you add a Model Context Protocol server partway through a conversation. It is sent in addition to an MCP connector beta header that supports pinned tool lists, meaning `mcp-client-2026-09-15` or `mcp-client-2026-11-21`. In the Python SDK, the argument to `client.beta.messages.create` lists both names:

```python
betas=["mcp-client-2026-11-21", "inline-tools-2026-09-15"]
```

Over HTTP, separate the two names with a comma in `anthropic-beta`. Include only one `mcp-client` header, one that your platform accepts. The `mcp-client-2025-11-20` version doesn't support pinned tool lists.